**Q: I run a wet lab and spend little time writing code. A colleague told me people like me have been picking up Claude Science too, even though it was made for computational folks. Is that true?**

Yes, according to Anthropic. Claude Science, Anthropic's agentic research app, is built first for computational and dry-lab biologists. Anthropic's early-access program found that wet-lab scientists and PIs (principal investigators, who lead labs) adopt it close behind that first group.

Anthropic explains the pattern with a comparison to another of its products: Claude Science extends the computational reach of wet-lab scientists and PIs the same way Claude Code did for non-engineers. Both the adoption finding and the comparison are Anthropic's own, and the finding comes from the early-access program.